An organization might hold a valid Console Admin API key that predates its access to Safety Cases and find that requests for them return 403. The key was created too early, and the remedy is to create a new Console Admin API key now that access is available. The same reasoning should not be assumed for a flagged message read, where a 403 may come from different causes and carry different messages. Both behaviors belong to the Safety Cases API within the Claude Compliance API.